Validation of `input_examples`, the sample inputs attached to a Claude API tool definition, is a job developers should do themselves. Each example ought to be checked against the tool's `input_schema`, the JSON Schema for its inputs. The API usually returns a 400 for an invalid example, but it does not always do so; for instance, it may not check when the schema uses `pattern`.